**Removing old tool results from an agent loop automatically**

An agent on the Claude API may keep resending a large tool result it no longer needs. To have the API clear older results once the conversation passes 150,000 input tokens, retaining one tool use, define this setting in Python:

```python
context_management = {
    "edits": [{
        "type": "clear_tool_uses_20250919",
        "trigger": {"type": "input_tokens", "value": 150_000},
        "keep": {"type": "tool_uses", "value": 1},
    }]
}
```

Pass it as `context_management` to `client.beta.messages.create`, together with `betas=["context-management-2025-06-27"]`. Set the trigger high enough that clears stay infrequent, because every clear breaks the prompt cache from the edit onward. This beta feature is tool use clearing, one of the context editing edits.